When a Claude Enterprise member's device is lost or stolen, an administrator may want to end that person's Claude sessions everywhere without dropping them from the organization. The same need comes up during a security incident, or while an account is being investigated ahead of a decision about removal. The Admin API covers this with a sign-out that applies to all browsers and devices: `POST /v1/organizations/users/{user_id}/sign_out`, which is in beta and requires the `write:members` scope.